**Possible values of `type` in the Remove User response**

*I'm writing a typed client for the organization endpoints. For the response to removing a member, do I need an enum for `type`, or is it fixed?*

A single literal is enough. In the response of the Claude API's beta Remove User endpoint (`DELETE /v1/organizations/users/{user_id}`), `type` states the deleted object type, and for Users its value is always `"user_deleted"`. A successful HTTP 200 body looks like this:

```json
{
  "id": "user_01WxYzAbCdEfGhJkMnPqRsTu",
  "type": "user_deleted",
  "user_id": "user_01WxYzAbCdEfGhJkMnPqRsTu"
}
```

Your type definition can therefore declare `type` as the constant string `"user_deleted"`, next to the string fields `user_id` and `id`, the second of which is deprecated.